So that users need not hunt for the integrations a workflow relies on, a Claude Cowork plugin ships with them bundled in its package. These might link to Salesforce, Asana, Slack, or a company's internal tools. They are MCP integrations, they cover what the plugin depends on, and among the components of a Claude Cowork plugin they go by the name connectors.